A veteran electrician reads that only 8.7% of Claude.ai conversations in Anthropic's AI Fluency Index (February 2026) included fact-checking. That puzzles her, since she compares every answer from Claude with her own knowledge and simply never types that she did.

Her silent check is one of the study's stated blind spots. Users may demonstrate fluency behaviors mentally, such as fact-checking Claude's claims against what they know, without expressing them in conversation. The report found this especially relevant for artifacts (code, documents, interactive tools and other outputs), which people might evaluate through testing and practical use.

The classification is also binary: each behavior was marked present or absent for each conversation. That likely misses arguable or partial demonstrations and overlapping signals between behaviors. The 8.7% is therefore best read as fact-checking visible in the conversation.